**How to work through "Real world prompting" in the recommended sequence**

These steps follow Anthropic's advice for "Real world prompting", its five-lesson course on bringing key prompting techniques into complex, real world prompts. The course is in the `real_world_prompting` folder of the GitHub repository anthropics/courses.

**Step 1. Finish the earlier tutorial.** Anyone who has not yet done the "Prompt engineering interactive tutorial" is strongly advised by Anthropic to complete it first, since it offers an in-depth exploration of various prompting techniques along with hands-on exercises. In the repository's suggested order of courses, that tutorial is second and "Real world prompting" is third.

**Step 2. Open the first lesson.** Begin with "Prompting recap". Anthropic recommends starting there because every lesson builds on key concepts taught in the previous ones.

**Step 3. Take the second lesson.** After the recap comes "Medical prompt walkthrough".

**Step 4. Move to the middle lesson.** The third of the five is "Prompt engineering process".

**Step 5. Complete the two closing walkthroughs.** The fourth lesson is "Call summarizing prompt walkthrough", and the course ends with the fifth, "Customer support bot prompt walkthrough".